**Which Claude API do server-side conversation threads belong to?**
*I've seen "threads" in Claude Managed Agents, and I also use Message Batches heavily. Which one do I call for the send-only-new-messages behavior?*

Call the Messages API. It is the API that supports message threads, and its support status is beta on every model, from `claude-haiku-4-5-20251001` to `claude-opus-5-6` and the other supported models alike. A message thread keeps the conversation on the server briefly, and you use it by adding `thread` and the beta header `message-threads-2026-08-12` to a `/v1/messages` request. Session threads in Claude Managed Agents are a different thing. Message Batches won't work for this either: a batch request item that includes `thread` ends with an `invalid_request_error` in the batch results.